The probe and `prefix_diff.py`, two preserved-thinking migration tools for Claude API harnesses, report model switches separately from prefix breaks (edits to history before a thinking block). The probe prints `model_drops=N` for each turn and `model_drop_turns` for each conversation, outside its prefix-break count. The diff script labels the request pair where the `model` field changed with the following, and never calls that change a MISMATCH:

```
model_switch=A->B
```